When a Claude-powered app scores higher after a prompt rewrite, the developer needs to know whether the gain is real or only noise. A confidence interval printed beside the headline score answers that question. Producing this summary line is the last job of the eval runner, the script or test file that also loads inputs, sends each through the app, grades what comes back and saves results for every case to disk.